# How to limit what Claude Code's Bash commands and file tools can reach

These steps use the Enterprise Admin Console, under **Organization settings > Desktop 3P**, to narrow the network and file access of Claude Code in the terminal.

1. **List hosts.** On the **Capabilities** page, add hosts to **Allowed egress hosts**. On macOS, Linux, and WSL2, Bash commands then run in the sandbox. From there they can reach your listed hosts, your OpenTelemetry endpoint, and `api.anthropic.com` unless **Block nonessential telemetry** is on.

2. **Remove any `*` entry.** A list that contains `*` has no effect in the terminal.

3. **Don't rely on object entries.** **Package managers**, **Public web pages (web fetch)**, and other entries that are objects do nothing in the terminal. A list that holds nothing else doesn't turn the sandbox on, and Bash commands can reach every host.

4. **Restrict file reads.** Turn on **Block reads outside working directories** on the same page. Claude's file tools can then read only within the session's working directories, and Claude Code asks before running a Bash command that names a path outside them.

5. **Weigh the telemetry switches.** On the **Telemetry & updates** page, **Block nonessential telemetry** affects more than the sandbox: it also turns off automatic updates and `/feedback`. The separate **Block essential telemetry** switch stops error reports from being sent.

The egress list has two limits that no step above removes. Developers can exclude a command from the sandbox in their own settings. On native Windows, or wherever the sandbox can't start, the list places no limit on Bash commands.